One compound appears under three different names in a medicinal chemist's notes, and she also wants to know how it works, what it acts on and how far along it is. DrugCore, the drug collection in the Amass Connector for Claude, carries those fields. The Amass listing in the Claude marketplace says that DrugCore holds 22K+ harmonized drugs and molecules, of which 5,200+ are approved. They come with modality, mechanism of action, targets, development stage, synonyms, structures and ChEMBL relationships. Synonyms address the chemist's naming problem, while mechanism of action, targets and development stage match her other questions. The connector reaches this collection through `search_amass_drugcore_records` and `get_amass_drugcore_record`.